A data leak can result when personal agents link disparate systems together and oversight of those agents is insufficient. For many organizations, this is the threat vector most likely to affect their agentic systems. The assessment belongs to Anthropic Deputy CISO Jason Clinton, who makes it while discussing how to govern internal risks in his CISO guide to agentic AI.